# How to build an accurate activity log for an async tools session

An activity log shows each tool call with its outcome and notes when a turn failed. For Claude Managed Agents (beta, header `managed-agents-2026-04-01`) sessions with async tools, where the agent continues working while calls run, follow these steps.

**1. Key the rows by call ID.** Open a row when a call's event arrives, such as `agent.custom_tool_use`. Messages, status changes, and other calls can appear before the result does, so look the row up by ID and never attach a result to the event just above it.

**2. Reserve one result slot per row.** On the stream of the thread that made the call, a call gets no more than one result event.

**3. Be careful with the author column.** Three parties can produce `user.custom_tool_result`: your client, the server when it closes a call (at an interrupt, for example), and one of the agent's scripts. Compare the event with your own send record:

| When the result appears | What you can log |
| --- | --- |
| Before your client sent a result | Not written by your client |
| After your client sent a result | Author not determined by the call ID |

When the server has closed a call, it ignores the result that you send, although your code keeps running.

**4. Collect failures from every signal.** `stop_reason` (Java, PHP: `stopReason`; C#, Go: `StopReason`) is no longer the only place to look for a refusal or a failed turn. Log `stop_details` (Java, PHP: `stopDetails`; C#, Go: `StopDetails`) from each idle event as well, and give every `session.error` event its own entry.